**Does streaming mean losing usage numbers?**

*Our dashboard logs tokens per request. I held off on streaming because I figured a stream carries only text.*

Usage is still reported, and in two places. In the Claude API event stream, the `message_delta` event, which carries message-level updates, contains usage information. In the Python SDK, the complete message returned by `stream.get_final_message()` exposes it too:

```python
with client.messages.stream(
    model="claude-opus-5-6",
    max_tokens=64000,
    messages=[{"role": "user", "content": "Summarize this changelog"}]
) as stream:
    final_message = stream.get_final_message()
    print(final_message.usage.output_tokens)
```

For a dashboard, the final message is the simpler choice, because the SDK has already assembled the usage and you don't have to collect it from events yourself.